**A click at [1280, 400] on a 1280-pixel-wide screenshot**

An x of 1280 is already off a 1280x720 screenshot, since valid x values run from 0 to 1279. A desktop driver should decline such a call ahead of any scaling. Adjusting it to 1279 would press a location that was not Claude's choice. In the beta computer toolset of Anthropic's TypeScript SDK, the driver declines by throwing `ToolError`, whose message Claude reads so that it can send a corrected call.

```typescript
import { ToolError } from "@anthropic-ai/sdk/helpers/beta/toolsets";

const SCREENSHOT_SIZE = { width: 1280, height: 720 };

function checkPoint(x: number, y: number): void {
  const { width, height } = SCREENSHOT_SIZE;
  if (x < 0 || x >= width || y < 0 || y >= height) {
    throw new ToolError(`[${x}, ${y}] is outside the ${width}x${height} screenshot`);
  }
}
```